No admin role is needed in organizations on Microsoft Foundry, Claude Platform on AWS, or Claude Models on Google Cloud (Anthropic managed) for the person who agrees to Anthropic's terms for a linked group. That person does have to be an admin of every other linked organization. They accept once, from a Claude API organization, and this covers the linked organizations that aren't HIPAA-ready and are set to **Customer use**. The terms in question are the Platform Zero Data Retention terms, accepted in the Verification Portal.